**Opting in to MCP change notifications**

Connecting to a server is not enough for a client to hear about changes under version 2026-07-28 of the Model Context Protocol (MCP). The client has to opt in. It does so by listing the event types that interest it, for example `"toolsListChanged": true` for changes to the server's tools, in a filter field called `notifications`. Sending that filter opens a stream that stays open over time and carries the notifications. The method name of the request that does this is `subscriptions/listen`.